**What should I type into Claude Cowork to get a clean decision record out of a messy thread?**

With your Decisions folder selected in Claude Cowork's chat bar, use this prompt:

```
Tell me what was actually decided, who owns each next step with the date they committed to, and what's still open or contested. Append it to the decision log: decision, owners, open questions, links back to the source messages. No commentary, just the record.
```

The first sentence names what to extract from the conversation. The second tells Claude where the entry goes and lists its four parts: decision, owners, open questions and links to the original messages. The last asks for the record alone.